To stay within Zoom REST API quotas, an integration should watch rate-limit response headers such as `X-RateLimit-Remaining`, add backoff between retries, and work on the assumption that quotas may be shared across the whole account. The reason is that no single global rule can be assumed: a limit can differ from one endpoint to another, and enforcement may happen per account, per app or per user. This guidance is one of the key learnings in `build-zoom-rest-api-app`, a skill of the partner-built Zoom plugin for Claude in the `anthropics/knowledge-work-plugins` repository.